The office manager at a dental practice, Grace, asked her developer for a small page where she can browse the sound files stored in Zoom Phone, open one, change it or remove it. The developer needs to know which OAuth permissions those four actions call for.

The Zoom plugin for Claude, in the anthropics/knowledge-work-plugins repository, lists them in `granular-scopes.md` under the Zoom Phone Audio Library endpoints. Browsing and opening are separate scopes: "List audio items" uses `phone:read:list_audios`, while "Get an audio item" uses `phone:read:audio`. "Update an audio item" uses `phone:update:audio`, and "Delete an audio item" uses `phone:delete:audio`.

Each of the four also comes with an `:admin` or `:master` suffix, such as `phone:read:list_audios:admin` or `phone:delete:audio:master`. Grace's page calls four endpoints, so the developer notes one scope for each.